**Once I switch on Check files, every file our members give Claude goes past our security server first, correct?**

That overstates the coverage. File checks are a beta part of Inference hooks for Claude Enterprise organizations. They check files that organization members upload on claude.ai, and they cover only some of those uploads. They also don't cover every way that content reaches Claude.

For a file that is covered, the `file` event fires before the file is stored, in organizations with **Check files** on. Your AI security server, the HTTPS service that issues allow or deny verdicts, can check the file's details. It gets the whole file only if an Owner turns on **Send file content**.